A failed token refresh in Claude Platform Linked billing (beta) isn't an ordinary error to retry. Certain retries end the customer's connection, the record linking their Claude organization to your user profile. Certain failures also call for pausing refreshes for every customer, and not just for the one affected. Work out which kind of failure occurred, using Anthropic's guidance on failed refreshes, before you send the refresh token again.